Claude Sonnet 5.6 and Claude Haiku 5.5 are the lower-cost models to try when optimizing the cost of an agent built with Claude. They come as a second step. The first step for most workloads is Claude Opus 5.6, and lowering the effort level is the other option to try after it. Whichever route you test, compare the candidates on cost per completed task.